# Lab exercise: a day-by-model token table in Python

**Goal.** Turn one week of Usage and Cost Analytics API (beta) results into a table with one line per day, as the legacy Usage and Cost API's daily report provided.

```python
client = anthropic.Anthropic()

rows = client.beta.organization.analytics.usage.list(
    starting_at="2026-09-01T00:00:00Z",
    ending_at="2026-09-08T00:00:00Z",
    time_bucket_width="1d",
    group_by=["model"],
    limit=1000,
)

days = {}
for row in rows:
    days.setdefault(row.starting_at, {})[row.group.model] = row.usage.total_tokens
```

**Why group by hand?** The response isn't a list of buckets with `results` inside. It's a flat list of rows ranked by `order_by`, each with `starting_at`, `ending_at`, dimensions in `group` and metrics in `usage` (or `cost` on the cost endpoint). Adding `order_by=time&order=asc` to the query returns the days oldest first.

**Why might the table have fewer than seven days?** Legacy responses kept empty buckets, but a combination without usage has no row here. Insert zeros for absent days, except the most recent ones, whose data might not have arrived.

**Why `limit=1000`?** `limit` is the number of rows per page, between 1 and 1,000, defaulting to 20. It counted time buckets in the legacy API. Seven days across four models could produce 28 rows, more than one default page. The Python SDK fetches the remaining pages during iteration.

**Extension.** Add `service_tier` and `inference_geo` to `group_by`. Usage with no tier or geo returns `null` in those fields, not the legacy `"standard"` and `"not_available"`. To select only rows without a geo, the filter `inference_geos[]=not_available` still works.